When a salesperson wants a deal preparation artifact from Claude to look better than the default result, the place to say so is the prompt. Naming the standard explicitly, for example by requesting top-tier design or the aesthetic of an industry-leading MedTech company crossed with a top creative agency, steers Claude toward stronger execution. Specific design language of this kind is what establishes the quality bar for the artifact.